`cwd` and `add_dirs` (TypeScript: `additionalDirectories`) are Claude Agent SDK options that point the agent at local paths. Claude Managed Agents (beta) runs in Anthropic's infrastructure, so a migration replaces those paths with session resources: you upload or mount the files that the agent needs. For local files the agent reads, that means uploading them through the Files API and mounting them as the session's `resources`.